Attributes & Claims, part of the SAML configuration for the Claude application in Microsoft Entra ID, is where the email claim for single sign-on (SSO) is set. The email claim should send `user.mail`. An organization that will use a different attribute for SCIM provisioning (available on Enterprise plans and eligible Console organizations only) should have the claim send that same attribute, since the SSO email and the SCIM email must be identical.